**I need to send more than plain strings like "ping" between participants in my Zoom Video SDK app on Windows. Is there a suggested format?**

Use JSON. The command channel is the Video SDK feature for exchanging custom data between participants, and the Windows command channel example in the partner-built Zoom plugin (part of Anthropic's knowledge-work-plugins repository) recommends JSON encoding whenever the data is structured. It includes `<json/json.h>` and puts every message inside a root object with two fields: `"type"`, which names the kind of message, and `"data"`, which carries the payload.

```cpp
#include <json/json.h>

Json::Value root;
root["type"] = type;
root["data"] = data;
```

The example's sample message has the type `"position"` and a payload holding `x` and `y` values.